Volunteers at an astronomy club share a telescope-booking bot, and their laptops run a mix of older and newer OpenSSL releases. They want one signing recipe that any of them can run for the certificate that protects Claude's path to their MCP server.

The manual Helm setup for MCP tunnels, in research preview on Claude Platform, supplies extensions through `-extfile`. That option works on OpenSSL 1.1.x, while `-copy_extensions` exists only in OpenSSL 3.0 and later. With `TUNNEL_DOMAIN` exported and the CA files in `data/`:

```bash
cat > data/tls.ext <<EOF
subjectAltName = DNS:${TUNNEL_DOMAIN},DNS:*.${TUNNEL_DOMAIN}
authorityKeyIdentifier = keyid,issuer
extendedKeyUsage = serverAuth
EOF

openssl req -newkey rsa:2048 -nodes \
  -keyout data/tls.key -out /tmp/server.csr \
  -subj "/CN=${TUNNEL_DOMAIN}"
openssl x509 -req -in /tmp/server.csr \
  -CA data/ca.crt -CAkey data/ca.key -CAcreateserial \
  -out data/tls.crt -days 90 \
  -extfile data/tls.ext
```

The first `openssl` command makes an RSA 2048 key and signing request. The second has the CA sign a 90-day server certificate.